A tool call in a Claude Managed Agents session stops and waits for your decision if its permission is `always_ask`, or if it is `auto` and no determination was reached. Go code using the SDK's beta session stream spots this pause on the union value from `stream.Current()`, by comparing its `EvaluatedPermission` field with the constant `anthropic.BetaManagedAgentsAgentEvaluatedPermissionAsk`.

```go
for stream.Next() {
    current := stream.Current()
    if current.EvaluatedPermission == anthropic.BetaManagedAgentsAgentEvaluatedPermissionAsk {
        fmt.Println("decision needed for", current.ID)
    }
}
```